**Access request: what a database administrator does for self-hosted Claude Managed Agents on Kubernetes**

To our PostgreSQL administrator: we run self-hosted Claude Managed Agents on Kubernetes, and its backup test and its restore cleanup need three statements that a database administrator runs while connected to the `postgres` database. Below, `<database>` and `<role>` are the names in our connection string. We read that string from `migrate.database.url` in the server values file, or from `database.url` when the first setting is absent.

**Statement 1: before a backup test.** A test loads the backup into a temporary second database. Please create it, owned by our role:

```sql
CREATE DATABASE <database>_restored OWNER <role>;
```

**Statement 2: during or after a backup test.**

```sql
DROP DATABASE <database>_restored;
```

Expect this request in either of two cases. If the load reports an error, we fix the cause, you drop the database, you repeat statement 1, and we load again. When the test is over, you drop the database one last time, because it has no further use.

**Statement 3: some time after a real restore.**

```sql
DROP DATABASE <database>_upgraded;
```

Please run this one only when we confirm it. A restore replaces the live database with the backup and leaves behind a database that ends in `_upgraded`. It contains everything that clients wrote from the backup until the restore. A drop cannot be reversed, so the database stays until we are certain that nobody needs those records.

The suffix tells you which rule applies: a `_restored` test database goes at the end of the test, and `_upgraded` waits for our decision.